"Repository breakdown" is the per-repository section of the Claude Code Review analytics dashboard at claude.ai/analytics/code-review. For each repository it lists PRs reviewed, comments resolved, and review runs, along with an estimated cost and a per-PR view. Those costs are list-price estimates, calculated before discounts or credits, and they include only reviews that Claude posted on a pull request.